**Sending pasted text separately from typed text (TypeScript Agent SDK)**

An app that tracks what a user pasted can send those pastes apart from the typed prompt and let Claude Code append them afterward, in order, possibly inside `<pasted_content>` tags. The TypeScript Agent SDK does this through the `pasted_content` array on an `SDKUserMessage`, from v0.3.277 onward. Each paste is one element, written as a string or as a list of content blocks. Two pitfalls apply. Non-text blocks are ignored, which means an image or document belongs in `message.content`. Claude Code also disregards the whole array once entries and the blocks inside them total more than 1,000.

```typescript
const message: SDKUserMessage = {
  type: "user",
  message: { role: "user", content: "Compare these two log lines" },
  pasted_content: ["build 41 passed", "build 42 failed"],
  parent_tool_use_id: null,
};
```